**Per-bucket TTL controls**

`CLAUDE_CODE_PROMPT_CACHE_TTL` (environment variable) and `promptCacheTtl` (setting) choose the prompt cache TTL for the main conversation in Claude Code and the Claude Agent SDK. `CLAUDE_CODE_SUBAGENT_PROMPT_CACHE_TTL` and `subagentPromptCacheTtl` do the same for everything else, such as subagents. Each control accepts `5m` or `1h` and takes precedence over `ENABLE_PROMPT_CACHING_1H`, which requests one hour for both buckets at once. This shell example sets one hour for the main conversation and five minutes elsewhere:

```bash
export CLAUDE_CODE_PROMPT_CACHE_TTL=1h
export CLAUDE_CODE_SUBAGENT_PROMPT_CACHE_TTL=5m
```